**I called `client.withOptions(...)` to change the base URL, then `client.messages().create(params)`, and the request still went to the old host. Why?**

Your second line uses the original client, which `withOptions()` never modifies. In the Anthropic Java SDK, the method takes a lambda that receives an options builder, and the new settings apply to the object it returns. Keep that return value and send the request through it:

```java
AnthropicClient clientWithOptions = client.withOptions(optionsBuilder -> {
    optionsBuilder.baseUrl("https://example.com");
    optionsBuilder.maxRetries(42);
});

Message message = clientWithOptions.messages().create(params);
```

The returned client reuses the original's connection and thread pools. You can call `withOptions()` on any client or on any service, and in each case the object you called it on keeps its previous configuration.